Priya, a graduate student, wrote her ocean-current simulation in Rust over two hurried semesters. The code works, but the structure is tangled and the indentation varies between files. Before handing it to her lab, she wants to reorganise it, tidy its layout and find her way around it in Claude Code.

All three jobs fall within the Rust Analyzer LSP plugin for Claude Code, according to its marketplace listing. The plugin supports refactoring operations, which restructure code. It includes integrated rustfmt formatting, rustfmt being the tool that handles the layout of the code. It also offers code navigation for .rs files, the files in which her Rust source lives. The plugin provides these by integrating rust-analyzer, the official Rust language server, with Claude Code.